**Q: Once the law-student plugin's setup is done, how am I supposed to know what to do with it? I never know where to begin with new tools.**

The setup is written to answer that. After writing your practice profile, the cold-start-interview skill of the law-student plugin in Anthropic's claude-for-legal repository offers: "Want to see what I can help with?" If you say yes, it shows a specific, tailored list of what the plugin does best, each item paired with a command to try, such as `/law-student:case-brief`. The offer is meant to solve two problems together: not knowing what to do first and not knowing what the plugin can do. The skill skips this step if you already named a concrete first task during the interview.